Some jobs in a patent-landscape research tool run so long that the server's time limit arrives before Claude finishes writing. The developer's handler logs every such run as a failure and restarts it from nothing.

With Resumable Messages, which are in beta on the Claude Messages API, a restart may be unnecessary. On a streaming request that enables them, hitting the server timeout ends the stream with a stop reason. The handler then reads the `message_delta` event, and if that event has a resumption token, it can resume the stream.

The handler should keep an error branch as well, because there are cases where the server timeout ends in a `timeout_error` instead. It needs to tell apart two endings: a stop reason, after which it looks for a token, and a `timeout_error`. These steps hold only for requests that enable Resumable Messages.